A team that wants to evaluate one particular design or flow can, by the guidance in Anthropic's Design plugin, run a study with 5-8 participants over 1-2 weeks. The plugin's user-research skill names usability testing as the method suited to that purpose. Its sample matches the 5-8 that the skill lists for user interviews, while its time is shorter than the 2-4 weeks given for interviews.